The warning shown on a Claude Enterprise MCP tunnel's page starts 30 days ahead of the expiry of the last valid connect token or certificate authority (CA). It has three gaps. The server certificate is never included. Nothing appears as long as another install's token or CA outlasts the one about to expire. For the **Your own CA** option it comes too late, because that CA needs replacing more than 90 days early. Your own reminders remain necessary.